Claude Code's `/insights` command, which produces an HTML report on how you work, is available on any plan and with any provider. Running it consumes tokens. The analysis goes through the same provider and account that your regular sessions use, and those tokens count against your plan or your API usage.